**How to catch Claude prompt-cache invalidators with automated tests (Python)**

A silent invalidator is code that alters the bytes of a Claude API prompt prefix between requests, so the cache never matches and nothing reports a failure. Tests can surface these before production does. The examples assume your own `build_system()` returns the system prompt string.

**Test 1: two builds must be identical.**

```python
def test_system_is_stable():
    assert build_system(flags={}) == build_system(flags={})
```

This fails when the builder embeds `datetime.now()`, `time.time()` or `uuid4()`. Such values make each request unique. The JavaScript equivalents are `Date.now()` and `crypto.randomUUID()`, and request IDs placed early in the content do the same harm.

**Test 2: count the prefixes that flags produce.**

```python
def test_flags_do_not_fork_prefix():
    variants = {build_system(flags={"beta": b, "verbose": v})
                for b in (True, False) for v in (True, False)}
    assert len(variants) == 1
```

A builder containing `if flag: system += ...` yields a distinct prefix for every flag combination. Two independent flags can therefore split traffic over four prefixes.

**Test 3: key order must not leak.**

```python
def render(d):
    return json.dumps(d, sort_keys=True)

def test_order_independent():
    assert render({"a": 1, "b": 2}) == render({"b": 2, "a": 1})
```

Remove `sort_keys=True` and the assertion breaks, which mirrors what happens to the cache when the same data arrives in another order. Iterating a `set` is non-deterministic too, and two builds inside one test run may happen to agree, so add a search for set iteration in anything that feeds the tools, the system prompt or early messages.